**What do I need to know about an integration before I can pick a successor for its legacy Claude workspace key? I'm auditing a dozen of them.**

Find out where each one's code runs, because that decides the replacement:

- **A workload with an identity provider:** Workload Identity Federation, which needs no long-lived key.
- **Code you run on your own computer:** CLI sign-in.
- **Any other code:** a personal key, which acts as you, or a service account key, which acts as a service account.

Sorting your dozen integrations into those three groups gives each one its target. Within the last group, a tool that only you run takes a personal key, while shared or unattended workloads take a service account key.